**Claude plugin**

A plugin is the package that a developer builds to bring a product or workflow into Claude. People add a plugin once, and it is then available to them on claude.ai, in the Claude desktop and mobile apps, in Cowork, and in Claude Code. The package holds whatever the integration needs, drawn from an MCP connector, skills, an MCP App, commands and agents.